**Auto mode and wildcard allow rules in Claude Code 2.1.326**

Auto mode in Claude Code, Anthropic's agentic coding tool, uses a safety check to decide on commands. Version 2.1.326 changed it to ignore some wildcard shell allow rules, such as rules that name no program or that start with `$HOME`, so the safety check decides those commands. It also began judging wildcard allow rules whose program is a Windows backslash path, which means those calls can be blocked. Exact rules keep their allow. The changelog added: "we plan to restore rules that start with `.\`".